**Questions and answers: type names in the Claude Messages API's `computer` toolset**

*How are the types for a computer action named?*
They come in families built on the action's name. For `hold_key`, the Claude Messages API defines `ComputerHoldKeyToolUseBlock` for the tool call, `ComputerHoldKeyInput` for the call's input and `ComputerHoldKeyConfig` for config overrides.

*What does `hold_key` do?*
It holds down a key or key combination for a specified duration. Keys are written in the same syntax that the `key` action uses.

*What are the types ending in `Config`?*
Each is an object of config overrides for one action. Besides `ComputerHoldKeyConfig`, there is `ComputerKeyConfig` for `key`, `ComputerLeftClickConfig` for `left_click` and `ComputerLeftClickDragConfig` for `left_click_drag`. The last two names look alike but serve different actions.

*What does `ComputerLeftClickInput` describe?*
It describes a click of the left mouse button at a specified (x, y) pixel coordinate. If `coordinate` is omitted, the click takes place at the cursor's current position.

*Which type shows who invoked a call?*
That is `ToolUseCaller`, the type of the `caller` field on computer tool use blocks such as `ComputerHoldKeyToolUseBlock`. It states whether the model invoked the tool call directly or a server tool invoked it on the model's behalf. The field sits on the block itself, beside `input` and `name`, so it is separate from the action's own input fields.